**Logging reasoning tokens for a dashboard**

*Building a metrics panel for Claude API calls. I see `output_tokens` in `usage`, but nothing at that level about thinking. Missing something?*

Go one level deeper. With adaptive thinking, where Claude picks its own reasoning length on each request, the count of tokens spent thinking is `thinking_tokens`, which sits inside `output_tokens_details` in the response's `usage` object:

```json
{
  "usage": {
    "output_tokens": 505,
    "output_tokens_details": {
      "thinking_tokens": 163
    }
  }
}
```

This sample response reports 505 output tokens and 163 thinking tokens. For your panel, the path to log is `usage.output_tokens_details.thinking_tokens`. Expect the figure to vary between calls, since Claude makes the decision afresh for every request and a simple factual question can get no thinking block at all.